**When a model is added or retired**

Adding or retiring a model creates no profile work for IT administrators who manage agency devices connected to Claude for Government. They leave the configuration profile, which carries the address the app connects to, as it is, and the change shows up in Claude Desktop's model picker. Which models a user can access is set by seat tiers. App updates are a separate matter, because some models can require a more recent Claude Desktop release than the one installed.